**Is `allowed_callers` mandatory for computer use?**

*Saw it in someone's config. Required? What values?*

It's optional, and the only value it can hold on the computer use toolset is `["direct"]`. The one parameter that the entry requires is `type`, which makes this a complete, valid item in the `tools` array of a Claude API request:

```json
{ "type": "computer_toolset_20260801" }
```

That single entry gives Claude 17 member tools, the individual actions such as `screenshot`, `type` and `zoom`, and your application executes each call. Besides `allowed_callers`, there are two more optional parameters: `configs`, which holds settings per member, and `cache_control`, which places a prompt caching breakpoint at the toolset definition. Those four parameters are the ones the entry accepts.